**Q: How long is the test at the end of AI Fluency for Small Businesses? Like, how many questions?**

The final course quiz for AI Fluency for Small Businesses, a Claude Academy course, has 7 questions. It comes at the end of the course and looks back over the material: the 4D Framework and its loops, how the course applies them to research, business data and everyday workflows, and the guidance on AI use policies. Claude Academy lists the quiz at 5 minutes, and you need a score of 80% or higher to pass it.